`/asana-setup` is a Claude Code command in the Asana plugin of the anthropics/claude-plugins-official repository. It guides a user through the one-time setup of a connection to Asana's V2 MCP server, which means creating an Asana OAuth app and then running `claude mcp add`. The command file declares one optional argument:

```
argument-hint: "[client_id]"
```

When the user supplies a Client ID, Claude writes it into the printed `claude mcp add` command in place of `YOUR_CLIENT_ID`. With no argument, the placeholder is left as it is.